**Gmail auth dropped halfway through an /oc-status run. Does it retry?**

No, it does not retry failures. If creating a Gmail draft fails partway through a run, the `/oc-status` skill in the litigation-legal plugin of Anthropic's claude-for-legal repository logs the failure and carries on producing markdown drafts, so the status emails to outside counsel still get written as files. Recovery is left to you: fix the Gmail authentication, then retry. The skill itself makes no second attempt at the failed Gmail drafts during that run.